The taxonomy in Anthropic's May 2026 Claude Cowork usage study had 20 categories of work, but none stood alone for marketing, finance, or HR. Anthropic said those functions are best represented by the "business process and operations" category, which covers tasks such as reconciling spreadsheets and building onboarding checklists. According to Anthropic, this is likely part of why that category occupied a third of all usage, at 33.4% of sampled sessions.